**Blanket "not found" responses from a beta feature**

When listing tag keys in the Claude Admin API returns `404`, the project tags endpoints aren't available to that request. Two of the causes relate to availability of the feature. One is that the organization doesn't have access to project tags. The other is that the request didn't carry the beta header, which has to accompany each call. The value to send in that header is `ce-project-tags-2026-10-09`.